**Progress updates when migrating to Claude Opus 5.6**

Progress updates are text between tool calls longer than a sentence or two, and Claude Opus 5.6 hides them by default. Earlier models expose such content. Claude Opus 5, 4.8, 4.7, 4.6, 4.5, 4.1 and Claude Sonnet 5 put all text between tool calls in `text` blocks. Claude Sonnet 5.5, under the `between_tools` thinking type, supplies a summary in each progress update. After the switch, an interface may stop showing this text or reasoning summaries, and the Messages API raises no error.